An operations lead wants colleagues to see the team's mail automations and switch them on or off without opening a code editor. Right now they message him each time.

The TypeScript email-agent demo from the Claude Agent SDK demos repository (anthropics/claude-agent-sdk-demos) specifies a component for it. `ListenersPanel`, in `client/components/ListenersPanel.tsx`, takes an array of `ListenerConfig` objects describing listeners, the event-driven scripts that handle email. For each one it shows the name, the description if there is one, and a button reading Enabled or Disabled. Clicking the button calls this function:

```typescript
const toggleListener = (id: string) => {
  const newEnabled = !enabledMap[id];
  setEnabledMap({ ...enabledMap, [id]: newEnabled });

  ws.send(JSON.stringify({
    type: "listener_toggle",
    listenerId: id,
    enabled: newEnabled
  }));
};
```

Here `enabledMap` is the component's state and `ws` is the WebSocket connection. The `listener_toggle` message tells the server which listener to enable or disable.